An engineering consultancy is building an internal gallery of good Claude working sessions for new hires to learn from. Its fetcher pulls transcripts of both local and remote sessions through one counter that permits 600 calls a minute, on the assumption that staying under this number settles the matter.

That counter models only part of the Compliance API's rate limiting. The 600 requests per minute are allotted per parent organization and shared across all keys, linked organizations and `/v1/compliance/*` endpoints. The remote session endpoints carry a second request budget in addition to the shared one. The local session endpoints have no second budget.

In practice, local session calls need only count against the shared 600. Remote session calls must fit within both budgets, so the fetcher should give them their own retry handling for 429 Too Many Requests responses, even when the overall counter shows spare room.